Eval hill-climbing, as carried out by `/claude-api hillclimb`, is a cycle applied to a Claude-powered app and a fixed eval. One pass consists of four actions: the eval is run, the failures are read, something in the codebase is changed, and the eval is run once more. The cycle repeats until one of two conditions is met. Either the score stops moving, or the budget runs out. How many rounds to run and when to stop remain the user's call.